**Q: Building hover cards for footnotes in an app that uses Claude's web search. What data comes with each footnote, and do I get a quote from the page?**

You get a short quote. With the web search tool on the Messages API, citations are always enabled, and they appear in the `citations` array of Claude's `text` blocks. Each one has the type `web_search_result_location` and includes:

* `url`: the cited source's address
* `title`: the cited source's title
* `cited_text`: up to 150 characters of the cited content
* `encrypted_index`: a reference that must go back to the API in multi-turn conversations

Size the card for a 150-character excerpt, and keep `encrypted_index` in your stored history. In Claude Managed Agents, web search is on by default in the agent toolset but comes without `citations`.